"Is this still experimental?" a product owner asked in June 2024 about a ferry-company chatbot that let Claude look up sailing times through the company's timetable function. Her team served the bot through the Claude API and was planning a second deployment on Vertex AI, and she did not want to ship on a beta.

The capability in question was tool use, and it was no longer in beta. On May 30, 2024, tool use came out of beta across the Claude API, Amazon Bedrock, and Vertex AI, with no beta header required. Both of her deployments were covered, and Amazon Bedrock would have been as well. The practical step for the developers was to send their tool use requests without a beta header, since from May 30, 2024 the feature worked without one on all three platforms.